A procurement officer at an analytics firm is checking what rights the company needs before staff download medical billing code files for a claims screen. The fraud-detection skill in Anthropic's Claude for Healthcare plugin requires a valid American Medical Association (AMA) CPT license for use of CPT, because CPT codes and descriptions are AMA copyright and CPT is a registered AMA trademark. The skill's README notes that payers processing claims typically hold one, so the officer confirms whether her firm does.

The National Correct Coding Initiative (NCCI), Physician Fee Schedule (PFS) and Medicare Coverage Database (MCD) datasets that the tool ingests carry the AMA's standard license notice, which she can read in the header of any fetched NCCI file. The tool does not redistribute CPT content. It reads the files that the user fetches under the user's own license.